Weighted yield, weighted duration, total DV01 and total market value are the four portfolio-level numbers produced when a bond portfolio is priced with the partner-built LSEG Financial Analytics Plugin. They are aggregated from per-bond data: clean price, dirty price, yield, duration, convexity, DV01 (sensitivity to a one basis point yield change) and currency. Claude is instructed to get that data by calling `bond_price` with every identifier, which is step 2 of the `/review-fi-portfolio` command.